**Q: Which memory tools can I configure individually on `anthropic_beta_bedrock_agent`, and how do I refer to them?**

A: Seven tools are available, and each is selected with the required `name` attribute of an entry in `tools.memory_toolset_20261030.configs`, the memory toolset's list of per-tool overrides. In this resource of the Anthropic Terraform provider, which defines a Managed Agents agent on Amazon Bedrock, the accepted values are "memory_list", "memory_read", "memory_search", "memory_write", "memory_str_replace", "memory_append" and "memory_delete".

The list allows at most one entry per tool, so all settings for a given tool belong in a single entry:

```terraform
configs = [
  { name = "memory_write", permission_policy = { always_ask = {} } },
  { name = "memory_delete", enabled = false },
]
```